A developer maintains an old Windows codebase where files use carriage-return line endings and some are not encoded as UTF-8. He worries that a suggested fix from the Claude Security plugin for Claude Code will arrive with its line endings or characters rewritten.

The plugin's patches are byte-faithful. The diff that git wrote reaches `F<n>.patch`, the patch file for finding number n, unchanged, and that includes CRLF and non-UTF-8 files. The script `patch_artifacts.py` writes the file from the raw diff, `F<n>.diff`, so no model re-types the diff's bytes along the way.

The one addition is a `#`-comment header above the first `diff --git` line, which names the finding and gives the apply command, among other details. `git apply` ignores that header.